**Q: I'd like to give a Claude Tag Bundle credential a descriptive label, maybe two lines with the owning team underneath. Any limits?**

Two lines won't work. The `display_name` body parameter of the Claude API's beta Update Bundle Credential endpoint is a single-line name of up to 255 characters. It is optional, so leaving it out of the request keeps the existing name. To include the team, put it on the same line:

```json
{
  "display_name": "Internal billing API (payments team)"
}
```

Send that body with `POST /v1/organizations/claude_tag/bundles/{bundle_id}/credentials/{credential_id}`. The credential keeps its `apc_` identifier after the rename.